**Q: We're a small shop, and honestly I don't know which sites we're up against in search. I'm guessing the Ubersuggest plugin for Claude only works if I already have a list of rivals?**

You don't need to start with a list, because finding them is one of the features. The Ubersuggest plugin's Claude marketplace listing describes three parts to its competitor research. It finds organic competitors, meaning sites that compete with yours in unpaid search results. It compares keyword overlap, the search terms you have in common. And it uncovers the pages that drive those competitors' traffic. The plugin's tool list includes a tool named `competitors`. A connected Ubersuggest account is required, and data access follows your plan limits.